Four platforms offer fast mode, the option for higher output tokens per second from Claude models: the Claude API, Claude Models on Google Cloud (Anthropic managed), Claude Models on Google Cloud (Google managed) and Microsoft Foundry. Being on that list does not mean that every model qualifies there, because status depends on model and platform. Certain models additionally require the `fast-mode-2026-02-01` beta header in Messages API requests. Look up availability and the header requirement for the chosen model first.